Which version of the Excel skill does a Claude Managed Agents (beta) agent get if the developer never states one? It gets the latest. An item such as `{"type": "anthropic", "skill_id": "xlsx"}` in the agent's `skills` array leaves the choice unstated, so the default of `latest` applies. A developer who wants one particular version, whether of a pre-built Anthropic skill or a custom skill, names it in the optional `version` field.